The Code with Claude Code of Conduct says that by attending the 2026 conference, attendees consent to being photographed, filmed or recorded by Anthropic or its designated representatives for marketing, promotional and educational purposes. Attendees may take their own photographs for personal, non-commercial use only. Photography or recording for commercial purposes requires prior written consent from Anthropic. Some sessions will be clearly marked as confidential or no-recording, and attendees must comply with those designations.